**A Claude API draft that breaks off: keep it or drop it?**

A report generator receives three paragraphs from the Claude API and then the response ends as a refusal. Those paragraphs are unfinished output, so the generator should throw them away rather than save or display them as the answer. A refusal that lands earlier, before anything was produced, leaves nothing to clean up. Both requests count against rate limits. The leftover blocks, or their absence, are found in `content`, and `stop_reason: "refusal"` marks both cases. In Python:

```python
if message["stop_reason"] == "refusal":
    blocks = []
else:
    blocks = message["content"]
```